Anyone subscribed to Pro, Max, Ultra, Team, or Enterprise can use plugins in Claude, since plugin access covers all of Claude's paid plans. A plugin packages a methodology, workflows, and tool connections into files that teach Claude a particular job, whether it is one of Anthropic's pre-built plugins for roles like Sales, Finance, and Legal or one built from scratch.